**Can I layer a proxy on top of my own transport?**

*Experienced with HTTP clients, less so with this SDK. My plan is to give `DefaultHttpxClient` both arguments so traffic passes through my transport and then out via the proxy.*

They don't stack. `DefaultHttpxClient` is the HTTP client class that the Anthropic Python SDK provides for its `http_client` argument, and when it receives both `proxy` and `transport`, the proxy takes precedence. Requests travel through the proxy, and the transport goes unused.

```python
from anthropic import Anthropic, DefaultHttpxClient

client = Anthropic(
    http_client=DefaultHttpxClient(
        proxy="http://my.test.proxy.example.com",
        transport=my_transport,  # not used, because proxy is set
    ),
)
```

Here `my_transport` stands for your own transport object. If requests have to run through it, leave `proxy` out.